The workshops at Code with Claude London: Extended (20 May 2026) were, Anthropic said, the same hands-on sessions it uses to train its own technical staff, adapted for attendees. They covered shipping a first managed agent, giving it memory, writing evals (evaluations) that move the score, and composing multi-agent systems. A live agent battle then put all of it to the test.